Requests sent with `files-api-2025-04-14`, the older beta header for the Claude Files API, get `expiresAt` back only when the file has an expiry set. `expiresAt` is the field that gives a file's expiry time. Without the header, `$client->files` in the Anthropic PHP SDK (0.43.0 or later) reports the property as `null` for a file that does not expire, which is a reason to prefer the header-free route.

```php
echo $temporary->expiresAt?->format(DATE_ATOM), "\n";
```